**Decision guide: which Commercial Legal component fits the task?**

Commercial Legal is a Claude plugin for commercial contract work. The situations below point to the component suited to each one.

*An NDA has arrived and a salesperson wants a quick read.* Use nda-review. This reference triages inbound NDAs (non-disclosure agreements) as GREEN, YELLOW or RED, and it was built so that sales and BD (business development) staff can self-serve before contacting legal. The aim is to spend lawyer time only where an NDA needs it.

*Someone asks how a contract reached its current terms.* Use amendment-history, which follows a contract through its base agreement and every amendment. It offers two outputs: a summary of all changes over time, or a provision trace that follows one specific clause.

*An issue needs sign-off and the approver is unclear.* Use escalation-flagger. It consults the escalation matrix in `~/.claude/plugins/config/claude-for-legal/commercial-legal/CLAUDE.md`, routes the issue to the right approver and drafts the ask.

*One detail of the practice profile is out of date.* Use customize, the guided way to change a single thing in the commercial contracts practice profile, such as an escalation contact, the risk posture or a playbook position, without running the whole cold-start interview again.

*A practitioner with several clients needs to move between matters.* Use matter-workspace. Its actions (new, list, switch, close and a practice-level detach) cover creating a matter, switching the active one, listing matters and archiving a matter.